**When the manual loop is the only option for Claude tool use**

Writing the tool-use loop by hand means your code processes Claude's tool calls, sends back tool results and manages the conversation. Developers in Python, TypeScript, C#, Go, Java, PHP or Ruby can delegate that work to the beta SDK tool runner. One Anthropic SDK offers no such runner, so the manual loop is the way to handle tool use there: the Rust SDK.